**I thought compaction was a chatbot thing. My Claude agent makes dozens of tool calls per task. Is it relevant to me?**

Yes, that is one of the two cases it suits best. Threshold compaction, a beta Messages API feature, automatically summarizes older context when input tokens reach a threshold. It is a good fit for:

- Multi-turn chats where you want users to stay in a single chat for a long period.
- Task-oriented prompts that need a lot of follow-up work, often tool use, that might exceed the context window.

Your agent falls in the second group. For both, summarizing older context extends the effective context length. Enable it by adding `{"type": "compact_20260112"}` to `context_management.edits` and sending the beta header `compact-2026-01-12`.